**Tools, system prompt and `tool_choice` all unchanged, but my cached messages still missed. What else should I check on the Claude API?**

Start with three common suspects, each of which invalidates the messages prompt cache:

- A change to `disable_parallel_tool_use`.
- A switch between having images in the request and having none, in either direction.
- A change to thinking parameters.

Thinking parameters always invalidate the messages cache, and they can reach further. On models that render the thinking configuration ahead of the tools and system prompt, the tool and system caches are invalidated as well. If those three are stable, check whether `output_config.effort` changed, since it can also invalidate cached messages, and whether web search or citations were toggled, which invalidates both the system and messages caches.